**When my .NET tool's HTTP call fails, I want Claude to get a clean message that I wrote. How do I control that text?**

Throw `BetaToolError` from inside the tool body. The C# SDK's tool runner (beta) converts it to a `tool_result` with `is_error: true` and the content that you supply. The C# runner exposes no hook for inspecting a tool result before it's sent to Claude, so the tool body is where you shape the error and where you log it. In this `Run` handler of a `BetaRunnableTool`, `CallExternalWeatherService` is your own method:

```csharp
Run = async (toolUse, cancellationToken) =>
{
    try
    {
        return await CallExternalWeatherService(
            toolUse.Input["location"].GetString()!,
            cancellationToken
        );
    }
    catch (HttpRequestException ex)
    {
        throw new BetaToolError($"Weather service unavailable: {ex.Message}");
    }
},
```